**Test plan for a handler that parses outcome evaluation events**

Scope: application code that consumes events from a Claude Managed Agents session with an outcome, meaning a goal plus a rubric that a grader checks after each iteration. The feature is beta and uses the `managed-agents-2026-04-01` header. Each case states the input and the platform behavior that the handler has to accommodate.

**Case 1: first grading pass.** Feed start, ongoing and end events with `iteration` `0`. The counter is 0-indexed, so the handler must accept `0` as the first evaluation and must not treat it as a missing value.

**Case 2: second pass.** Feed events with `iteration` `1` and expect them to be recorded as the re-evaluation after the first revision.

**Case 3: linking.** Given a `span.outcome_evaluation_end`, the handler finds the matching start event by `outcome_evaluation_start_id` and the outcome by `outcome_id`. It stores all four `usage` counts: `input_tokens`, `output_tokens`, `cache_creation_input_tokens` and `cache_read_input_tokens`.

**Case 4: early interrupt.** A `user.interrupt` pauses the outcome and yields an end event with `result` (`Result` in C# and Go) set to `interrupted`, even when evaluation had not started. If no `outcome_evaluation_start` fired first, `outcome_evaluation_start_id` is an empty string, and the lookup from case 3 must tolerate that. Starting a new outcome is allowed afterward.

**Case 5: mid-run guidance.** A `user.message` directs the agent's work as it progresses. It is optional, so a run containing none is valid: the agent iterates unaided until it succeeds or exhausts its iterations.

**Case 6: unusable rubric.** Feed `result` `failed`, which is returned when the rubric does not apply to the deliverables, as with a description that contradicts it. Expect the session to become `idle`.